A stuck research project can be tested for over-constraint by releasing one commitment at a time. Swap the organism or cell type while question and method stay; swap the method while system and question stay; swap the question while system and method stay. Should one of those variants look better than the starting idea, too much had been locked in. That test is the Unfixing Exercise, Phase 8 of the Parameter Fixation Strategy reference in Anthropic's bio-research plugin.